**Q: Can Claude Code send metrics to one collector address and logs to another?**

Yes. Each of the two signals has its own OTLP variables, and Claude Code uses them instead of the general `OTEL_EXPORTER_OTLP_ENDPOINT` or `OTEL_EXPORTER_OTLP_PROTOCOL` for that signal. Metrics use `OTEL_EXPORTER_OTLP_METRICS_ENDPOINT` and `OTEL_EXPORTER_OTLP_METRICS_PROTOCOL`. Logs use `OTEL_EXPORTER_OTLP_LOGS_ENDPOINT` and `OTEL_EXPORTER_OTLP_LOGS_PROTOCOL`. The protocol variables accept `grpc`, `http/json` or `http/protobuf`.

```bash
export OTEL_EXPORTER_OTLP_METRICS_PROTOCOL=http/protobuf
export OTEL_EXPORTER_OTLP_METRICS_ENDPOINT=http://localhost:4318/v1/metrics
export OTEL_EXPORTER_OTLP_LOGS_PROTOCOL=http/json
export OTEL_EXPORTER_OTLP_LOGS_ENDPOINT=http://localhost:4318/v1/logs
```

Managed settings can block this. On v2.1.217 or later, when they set the general endpoint, Claude Code removes developer-set per-signal endpoints at startup, and a managed general protocol removes developer-set per-signal protocols.